`alwaysStartWithDefaultModel` is a top-level key in the Claude Desktop on third-party (3P) configuration. Set to `true`, it makes every new conversation and session start from the default model, which is the first entry in `inferenceModels`, at its default effort level:

```json
{
  "inferenceModels": ["claude-sonnet-5", "claude-opus-5"],
  "defaultModelEffort": "medium",
  "alwaysStartWithDefaultModel": true
}
```

Here each new conversation or session opens on Claude Sonnet 5, at the medium effort that `defaultModelEffort` names.